**Trust level of a late result (Claude Messages API, async tools)**

A late result is a `tool_result` block that an application sends for a call after first answering it with `status: "running"`. It has the same standing as any other tool output, which means it is untrusted and the application has to handle it that way. Repeating the job ID from the running result can help Claude tell which call the output belongs to when several calls are running, but the ID does nothing to change the trust level of the content.